Ingrid supports customers whose clients still reach her company's MCP (Model Context Protocol) server over SSE. The server's Server Card, a JSON description of how to connect, lists more than one remote endpoint. Her tests keep landing on the HTTP one, which the card lists first.

When a card lists several remotes, the MCP Inspector CLI uses the first one unless `--transport` is given. Adding `--transport sse` picks the first remote of that type, and `--transport http` does the same for HTTP:

```bash
mcp-inspector --cli --server-card https://example.com/mcp/server-card \
  --transport sse --method tools/list
```

If the card has no remote of the requested type, the run exits `1`. Ingrid can therefore run the command once per transport to exercise the first SSE remote and the first HTTP remote separately.